**Which tools come with the UserTesting plugin for Claude? Exact names, please.**

Ten tools appear on the UserTesting plugin's Claude marketplace listing:

```
ut___accounts
ut___audiences
ut___check_approval_status
ut___create_test
ut___launch_test
ut___test
ut___test_plan
ut___test_summary
ut___workspaces
x_amz_bedrock_agentcore_search
```

Nine of the ten begin with the prefix `ut___`, which is written with three underscores. The exception is `x_amz_bedrock_agentcore_search`, the only name without that prefix. Five names contain the word "test" and are easy to confuse: `ut___create_test`, `ut___launch_test`, `ut___test`, `ut___test_plan` and `ut___test_summary`. The other four `ut___` tools are `ut___accounts`, `ut___audiences`, `ut___check_approval_status` and `ut___workspaces`.